An online store may receive a question in German, another in Korean and a third in Bengali within the same hour. Handling them does not call for three bots, because all Claude models process input and generate output in most world languages that use standard Unicode characters. Quality varies by language, so the store should test the languages its customers use. With that testing done, a single Claude-based customer support chatbot can serve all of these customers.